**Worked example: planning a B2B app with the Clerk plugin for Claude**

Suppose a developer is building a Next.js product for business customers and has added the Clerk plugin from the Claude marketplace. The plugin's listing says it offers framework-specific examples through natural language prompts, naming Next.js, React and Expo among others, so the developer can write each request as a plain sentence. The prompts below are illustrations.

*Step 1: basic authentication.* The listing promises up-to-date snippets for the Clerk SDK (software development kit) and implementation patterns for sign-in flows, session management and route protection. A first prompt might read: "Show me a Clerk sign-in flow for Next.js, and how to protect a route."

*Step 2: customer accounts.* Each business customer needs its own group of users within the one product, which makes the app multi-tenant. Building multi-tenant B2B (business-to-business) apps with organizations and role-based access is one of the listed uses. The developer could ask: "How do I set up Clerk organizations with role-based access?"

*Step 3: launch.* To open the product to a limited group first, the developer turns to waitlists and early access flows, which the listing says the plugin helps configure.

*Step 4: payment.* Billing is the last piece, and implementing it is also among the tasks in the listing.

If the team later adds a version built with Expo, the same style of prompt can name Expo instead of Next.js. The tools named on the Clerk listing number two: `list_clerk_sdk_snippets` and `clerk_sdk_snippet`.